When an Etsy seller asks when to run a sale, or wants a sale plan, two things are useful: the upcoming good moments for a sale and the profit at the planned discount percentage. Black Friday and Mother's Day are examples of such moments. Both answers come from choose-sale-dates, a skill included in Sale & Profit Check for Etsy, which is a plugin in the Claude marketplace.